`client.beta.sessions.events.stream(session.id)` in the Python SDK gives a context manager for a Claude Managed Agents (beta) session's events. Enter it with `with ... as stream:`, iterate synchronously with `for event in stream:`, and dispatch with `match event.type`. A `case` can carry a guard, which here limits a branch to permitted custom tool calls. `call_tool()` is your own function.

```python
with client.beta.sessions.events.stream(session.id) as stream:
    for event in stream:
        match event.type:
            case "agent.custom_tool_use" if event.evaluated_permission == "allow":
                result = call_tool(event.name, event.input)
            case "session.status_terminated":
                break
```